# Decision guide: who should see your Claude project on Team or Enterprise

Claude Team and Enterprise plans offer two ways to open a project to colleagues: a visibility setting chosen at creation, and invitations to individual members.

**Only you and people you pick should use it.** Choose "Keep it private" when creating the project. Viewing and using it is then limited to you and the members you invite.

**The whole organization should use it.** Choose "Share with your broader organization." Everyone in your organization can view and use the project, provided administrators have enabled this option. Colleagues looking for projects that other members shared with the organization check the "Organization" tab at claude.ai/projects. That page also has "Your projects," which lists the ones a person created, and "Shared with you." Tell anyone who cannot locate the project to look in all three.

**Specific colleagues need access.** Team and Enterprise users can share a project with other users in their organization, unless their admin has turned project sharing off. Each invited member gets one of two levels:

| The colleague needs to... | Level |
|---|---|
| Read the contents, knowledge and instructions, and chat in the project | "Can view" |
| Change project instructions or knowledge | "Can edit" |
| Update member settings | "Can edit" |
| Add project tags (beta, Enterprise plans) | "Can edit" |

"Can view" members cannot edit the project, but they are still able to chat within it. A colleague who only asks Claude questions against the uploaded material needs nothing more than that level.